What the `read` role may do under `slab/` it may also do in a nested copy of that prefix, and the same holds for the prefixes of `ingest`, `maintenance`, `media-erasure` and `verify`. These five are IAM roles for Anthropic's access to an Amazon S3 bucket in customer-owned storage, part of the Enterprise Frontier Safeguards beta. Lifecycle rules and the bucket policy extend to the nested prefixes too. The parent prefix that holds them is `safeguards-data/`, for example `safeguards-data/slab/`.